**`evals/case-01/expected.md` in launch-your-agent**

`evals/case-01/expected.md` is the file where the launch-your-agent skill for Claude Managed Agents saves the day's first verified output at close, for fresh-data recurring tasks such as news, raises or monitoring. In those tasks golden answers age out by design, so the skill treats the Outcome rubric itself as the eval. The saved file is a regression baseline for the next agent version and is not a permanent golden answer.